**Decision guide: does the Square plugin match the job?**

A person running a business on Square can compare a task with the claims in the Square plugin's Claude marketplace listing. The table pairs common needs with the capability that the listing states.

| The need | What the listing says the plugin does |
|---|---|
| Work related to the checkout counter | Handle point-of-sale operations |
| A report on the business's finances | Generate financial reports |
| Running the business more generally | Manage business operations |
| Checking stock | Track inventory |
| Seeing how sales are trending | Analyze sales patterns |
| Taking a payment | Process payments |

A task involving customer records or past transactions also fits the description, since the listing includes managing customer profiles and viewing transaction data among the things available on Square's commerce platform.

The next consideration is how the user wants to work. The listing describes point-of-sale operations, financial reporting, and business management as happening through Claude's natural language interface, so the plugin is presented for people who want to ask for these things in plain language. Its stated aim is "streamlined commerce management."

A technically minded evaluator can also check the tool list, which has three entries: `get_service_info`, `get_type_info`, and `make_api_request`. Those three names make up the full set of tools shown on the Square plugin's marketplace page.